**I finished my Claude Cowork plugin and assumed I'd just push it to the company catalog myself. Isn't that how it works?**

In practice it's a hand-off. You take the plugin to whoever owns your organization's private marketplace, which is the admin-managed catalog of company-approved plugins, and that person publishes it.

Who the owner is varies by company. It might be a team lead, an enablement or operations owner, or IT. At publish time the owner also chooses how the plugin reaches everyone else: Available to install, Installed by default, or Required. Your part is to bring the plugin to that person, and the publishing step in Claude Cowork belongs to them.